Writing a summary costs tokens: when threshold compaction (the Claude Messages API beta `compact-2026-01-12` for automatic summarization) triggers, the API samples one additional time, and that work is billed and contributes to rate limits. The response breaks it out as a `compaction` entry ahead of the main `message` entry, inside the `usage.iterations` array.

```json
{
  "iterations": [
    { "type": "compaction", "input_tokens": 180000, "output_tokens": 3500 },
    { "type": "message", "input_tokens": 23000, "output_tokens": 1000 }
  ]
}
```